**Am I right that the TRES Finance Plugin for Claude Code can compare my TRES wallet balances with DeBank?**

Yes, that's correct. The skill that does it is `tres-asset-balance-validation`, one of the skills included in the TRES Finance Plugin. It validates the wallet balances held in TRES Finance against DeBank and then generates a discrepancy report. According to its description in the Claude marketplace listing, the skill is meant to be used whenever a user asks to validate, verify, cross-check or audit their TRES balances, so a request phrased with any of those verbs matches its stated purpose.